**Q: We still have a job on claude-haiku-4-5 that finishes truncated responses by sending the partial text back as an assistant message. Do we pay for our prompt only once, since it's really one answer?**

No, you pay for the prompt twice. The continuation is a second API request that contains the original user prompt again, so those input tokens are read and charged in both calls. The May 8, 2024 Claude Cookbook notebook on sampling past max tokens warns of being "double-charged" for the prompt's input tokens with this approach.

This assistant-prefill method applies only to the legacy Claude Haiku 4.5. On Claude Opus 5.5, Claude Sonnet 5.5, Claude Fable 5.1 and Claude Haiku 5.5 it returns a 400, and a single request with a larger `max_tokens` usually suffices.